**Q: Best agent layout for a plan, code, test, deploy pipeline?**

Workflow-based organization fits, with one agent for each stage. The component-patterns reference in the plugin-structure skill of Anthropic's plugin-dev plugin describes it for Claude Code plugins and gives this set of files in `agents/`:

- `planning-agent.md` for the planning phase
- `implementation-agent.md` for the coding phase
- `testing-agent.md` for the testing phase
- `deployment-agent.md` for the deployment phase

The reference recommends the pattern for sequential workflows, stage-specific expertise and pipeline automation. It is one of three agent patterns described there. The other two group agents by primary role (such as `code-reviewer.md`) or by specific capability (such as `python-expert.md`).